**Quoting from a customer's STEP file**

Geometry from a customer's STEP file can be used in a quote, on two conditions. Processing continues only after the estimator's Gate 3, and the internal sheet must flag the reading as unverified, whether the file was imported or read as text. In Anthropic's claude-for-manufacturing plugin, the geometry estimate contract gives `quote-build` this rule for any estimate whose `origin` is `customer_step`.